A podcast hosting service uses Claude to write show notes from episode transcripts. Its eval runner sends as many requests in parallel as it can, a setting chosen back when only the quality score mattered. Now the team wants the notes delivered faster, and a developer plans to read timings from the same runner with the same setting.

That setting has to change first. Timed runs for latency optimization of a Claude-powered app use a fixed concurrency, meaning a set number of requests in flight, rather than a maxed-out one. This is one of the places where the latency rules override the habits of an ordinary eval hill-climbing loop, in which a developer repeatedly changes the app and reruns the eval. The developer picks one concurrency value and holds it for the timed runs of the baseline and of each candidate configuration.